**Where Notion, Confluence, Guru and Coda fit**

Four products share one connector category in the `human-resources` plugin that Anthropic keeps in its knowledge-work-plugins repository, but they differ in status. Guru and Coda are named as other options. Notion and Atlassian (Confluence) come as included MCP servers. The category covering all four is knowledge base, and plugin files refer to it as `~~knowledge base`.